**How does Claude run something like `ls` or `python script.py` in its sandbox? Is there a setting for shell access?**

Shell commands go through `bash_code_execution`, and there is no separate setting for it. It is part of the Claude API's code execution tool, a server-side tool that gives Claude a sandboxed container on Anthropic's infrastructure. As soon as `code_execution` is in the request's `tools` array, Claude gains access to `bash_code_execution` automatically. In Python:

```python
tools = [{"type": "code_execution_20260120", "name": "code_execution"}]
response = client.messages.create(
    model="claude-opus-5-6", max_tokens=16000, messages=messages, tools=tools
)
```

The commands execute inside that container, which has no internet access. Their output comes back in `bash_code_execution_tool_result` blocks, where `return_code` tells you whether the run succeeded or failed.